**Correct what failed, then restart the MCP tunnel switch**

**Correct what failed** is the recovery step that comes just before a retry of a Docker Compose connect token switch in Claude Enterprise MCP tunnels. Once the cause is dealt with, the switch starts over from its first step, **Store the new token**. That step writes the new connect token to `data/connect-token`. Only afterward do you start a second tunnel client, which reads the token from that file, and then run the command that stops the old client.